All four current Claude models share one baseline of capabilities on Claude Platform. Claude Haiku 5.5, Claude Sonnet 5.6, Claude Opus 5.6 and Claude Fable 5.2 each take text and images as input and return text as output. Each one also has multilingual capabilities and supports tool use, so these features are present from the fastest model to the most capable one.